**Q: My tool-result helper always sets `is_error: false` on success. Can I just add `status: "running"` next to it for async tools on the Claude Messages API?**

No. A `tool_result` block can't carry both `status` and `is_error`, whatever values they hold, and `is_error: false` counts as having the field. When you use `status`, which async tools rely on to mark a slow call as still running, drop `is_error` from that block entirely. To report an error through `status`, use `"failed"`, which means the same as `is_error: true` and follows the same rule for `content`: it must be text, and it can't be empty.

```json
{ "type": "tool_result", "tool_use_id": "toolu_01", "status": "failed", "content": "The build stopped with exit code 2." }
```